`state` in a Claude API telemetry destination (a registered OpenTelemetry export endpoint) tells whether the destination receives deliveries. It is a JSON object with a `type` field, not a plain string. In the response to `POST /v1/organizations/telemetry_destinations`, a freshly created destination is enabled, so the field appears as below. The other possible `type` is `"disabled"`, which comes with a read-only `reason` object.

```json
"state": {
  "type": "enabled"
}
```